Tool names such as `allo_get_team_analytics`, `allo_get_calendar`, `allo_crm_search`, `allo_get_call_flow` and `allo_get_me` have one thing in common: each starts with `allo_`. That prefix matches the name of the plugin they belong to, Allo, a sales communication connector listed on the Claude marketplace. No tool named on the page at claude.com/marketplace/plugins/allo goes without it.